# Questions and Answers on the Intuit Accountant Suite Connector for Claude

**What is it?**
Intuit Accountant Suite is a connector in the Claude marketplace that accounting and bookkeeping firms use to work on QuickBooks client books.

**Can it write to a client's books, or only read them?**
It can record entries. The kinds named in its listing are bills, expenses, payments, deposits, transfers and adjusting journal entries.

**What can it do with invoices and estimates?**
For both invoices and estimates, it can create, update, send and duplicate them. It can also set up recurring invoices.

**Does Claude act without asking?**
That depends on the user's choices. The user selects which actions Claude can take on its own and which need approval. A firm's accountant might, as one example, choose to require approval before an invoice is sent.

**Is there a record of what was done?**
Yes. The connector provides a full audit log of completed work.

**Is it useful for anything beyond recording transactions?**
It also serves advisory work. An accountant can put a question to Claude about what is driving a client's cash or margins, and the answer is drawn from the books of that client.

**What if a firm has no Intuit Accountant Suite account?**
The listing says that anyone without an account can create one for free.